# Interface specification: rendering Claude's streamed blocks as panels

**Scope.** This specification covers a chat window that displays a streamed Claude Messages API response, with one panel per content block.

**Panel lifecycle.** A `content_block_start` event creates a panel, `content_block_delta` events (one or more) update it, and `content_block_stop` finalizes it. The window routes each event by its `index`, which all three event types include. A text panel is blank at creation, because its block opens as `"content_block": {"type": "text", "text": ""}`.

**Behavior by delta type.**

1. `text_delta`: append the value of `text` to the panel.
2. `input_json_delta`: the block is a `tool_use` block, meaning a tool call. Show a "preparing tool call" label.
3. `thinking_delta`: update the thinking panel as described below.
4. `signature_delta`: display nothing. This is the final delta of a `thinking` block, and the window stores its `signature` with that block.

**Tool panels.** The window must not treat a single delta as the finished input, because `partial_json` holds an incomplete JSON string. This delta stops partway through a city name:

```json
{"type": "content_block_delta", "index": 1, "delta": {"type": "input_json_delta", "partial_json": "{\"location\": \"San Fra"}}
```

**Thinking panels.** Content depends on the thinking `display` value. When it is `"summarized"`, the `thinking` field of the deltas carries a summary of the thinking, and the panel shows that summary. When it is `"omitted"`, each `thinking` block sends at least one `thinking_delta`, every `thinking` string is empty, and the panel shows only an activity indicator. The signature is stored under either value.